# Design note: keys for a table of Claude Enterprise token usage

**Context.** An existing dashboard loads data from Get Token Usage Over Time, found at `GET https://api.anthropic.com/v1/organizations/analytics/usage_report` in the Claude API. The endpoint returns token usage in time buckets, is offered to Claude Enterprise organizations and requires an API key scoped to `read:analytics`. Since it is a legacy report, any new integration belongs on `GET /v1/organizations/analytics/usage` in the Usage and Cost Analytics API.

**Row keys.** Each stored record combines `organization_id` from the top level of the response, the enclosing bucket's `starting_at` and `ending_at`, and the dimension values of one row in `results`. A dimension is populated only when it appears in `group_by[]`, so those columns allow nulls.

**Identifier formats.**

| Field | Example |
|---|---|
| `organization_id` | `org_013FP9SaFPBg7Kw7fetjn6cF` |
| `rbac_group_id` | `rbac_group_012rppKaSVsmTo6NqRDXQXNF` |
| `slack_channel_id` | `C0123ABCDEF` |
| `claude_tag_user_id` | `U0123ABCDEF` |

**Joins.** `claude_tag_user_id` identifies the Slack member behind Claude Tag (Claude in Slack) usage. It is not a claude.ai user ID and must not be joined as one. It also cannot be combined with `group_by[]=rbac_group_id`, so per-user and per-team views need separate queries.

**Totals.** An RBAC group is a team, and a user in several groups contributes full usage to each group's row. Those rows overlap and can sum to more than the organization's total, which comes from the same query without `group_by[]`.

**Freshness.** The loader also saves `data_refreshed_at`, because buckets beyond that timestamp are incomplete.